A first-year fourth-grade teacher faced a Sunday evening with three lessons unplanned, a group activity to invent, and one student who needed an individual support plan. ClassDojo offers help for exactly those jobs through Sidekick, its AI teaching assistant powered by Claude. According to Anthropic's ClassDojo case study, every teacher gets Sidekick, and it helps with lesson planning, creating activities and developing interventions for individual students, meaning targeted plans for a particular child. The case study describes the result as instantly eliminating hours of administrative work. Those tasks match what ClassDojo's Brendan Kereiakes named as major drains on teachers' time, including lesson planning and behavior interventions. The new teacher could take each item on her list to Sidekick.